**WeInc plugin for Claude: what's actually in it?**

Three items appear under "What's included" on its Claude marketplace listing: `make-website`, `own-domain` and `put-page-online`. Each one covers a different kind of request. The first, `make-website`, is for when you ask for a website. The second, `own-domain`, applies when you want your site on its own address. The third, `put-page-online`, is for when a page, artifact or HTML is already in the chat and you want it published. Between them they handle building a new site, giving it an address of your own, and putting an existing page online.